Ingrid tried to block the shell in general while leaving one exception for her build scripts. Claude Code now refuses the build scripts too, although her exception is clearly the narrower rule.

```json
{
  "permissions": {
    "allow": ["Bash(npm run *)"],
    "deny": ["Bash"]
  }
}
```

The cause is the order in which Claude Code evaluates permission rules: `deny` first, `ask` second, `allow` last. The first rule that matches settles the outcome, and how specific a rule is plays no part. The bare `Bash` rule matches every Bash command, so an `npm run` command is blocked at the `deny` stage before the `allow` entry is considered. A broad `ask` rule would likewise take priority over a narrow `allow` rule. Ingrid removes `Bash` from `deny` and lists only the commands she wants blocked.